**Q: I'm new to this kit. Why bother with a tiny trial run first, and what happens if it crashes? I'd guess Claude just swaps in another model and retries.**

That guess is mistaken. If the probe errors, the baseline step of Anthropic's single-agent-loop-kit skill tells Claude to stop and sort the problem out with the person, and not to try other models or request shapes on its own. The probe is a two-task run made before the full baseline, and it exists to prove early what a full run would otherwise discover twenty tasks in. It confirms three things: the credential works, the network or sandbox lets the app reach the model, and the model accepts the app's requests.